**Restoring network access for shell commands in Claude Desktop**

A user's Code sessions in Claude Desktop can lose all host access for shell commands when the device's MDM profile keeps the local configuration and no egress hosts were ever entered, leaving the value at **Not set**. With that kind of profile, the remedy is on the user's side. Have the user open the in-app configuration window and enter each host the commands require under **Capabilities > Allowed egress hosts**.